PROVEN is the best of the three verdicts that the Code Modernization plugin's `modernize-verify` command gives a module, ahead of PARTLY PROVEN and NOT PROVEN. The command treats it as evidence, not approval. A named person still has to sign `analysis/$system/VERIFICATION.md`, where `$system` is the name of the system. Once that is done, the next step is either the next module in the brief or this command:

```
/code-modernization:modernize-harden $system
```